**Small tool sets are usually faster loaded upfront**

If a Claude Agent SDK agent has under roughly 10 tools and their definitions fit comfortably in the context window, putting all of them in context from the start typically gives better speed. On-demand discovery costs an additional round-trip for every search. That price is recovered with a large tool set, because each turn then carries less context. This trade-off determines whether tool search, the SDK's on-demand tool loading, helps a given agent.